In a migration from API keys, `workspace:developer` is the Workload Identity Federation scope that preserves what a workspace API key could do, provided the federation rule is in the same workspace as the key. Its narrower sibling, `workspace:inference`, is meant for workloads that only call Claude and never manage Files, Skills, or other resources. Unset `ANTHROPIC_API_KEY` and `ANTHROPIC_AUTH_TOKEN` during the move, because the Claude SDK lets either variable override federation entirely.